A hiking-trail guide app is leaving Google Cloud KMS for AWS KMS. Its developer hunts through the Claude Console for a way to point the production workspace at the newly created key and finds none.

No such swap exists. A customer-managed key (CMEK), the key a customer holds and Anthropic encrypts data with, is attached to a workspace permanently. On Claude Platform, the way to change keys is a new workspace:

1. Create the new key and register it with Anthropic.
2. Create a new workspace.
3. As an Organization Admin, open the Data retention page, select that workspace, choose the key under **Encryption key**, and save.
4. Move the app's traffic over.

Attach the key before sending traffic, since a key can take up to a day to take effect on a workspace already serving requests. CMEK is available through Enterprise Frontier Safeguards (beta) or Enterprise Data Controls.